Request acceptance on Claude Platform says nothing about which Enterprise Frontier Safeguards (EFS) bucket or key handled a customer's data. A workspace that isn't linked to the customer takes the request too, and then uses its own key, bucket and retention settings. The customer's bucket and key come into play when the platform company sends the traffic through the workspace linked to that customer and includes the customer's user profile ID on each request.